Weeks of interviews taught a founder that landlords struggle with something slightly different from what she first believed, yet her product sketch has barely changed. Anthropic's Founder's Playbook treats the design of the final solution concept as a reality checkpoint for this risk. The test is whether the design addresses the problem that the validation process revealed, and not the problem the founder originally assumed going in. By this point in the Idea stage the problem is known to be real, she knows who has it, and the evidence supports a concept. The guide has her use Claude to develop and challenge that concept from every angle with questions such as these: What are the gaps? What alternatives exist? What would have to be true for this solution to work at scale?